# Code review: an ant CLI script that targets another API host

A teammate submitted this shell script for the `ant` CLI, latest version. It is meant to list models through a different API host with the sign-in stored under the profile `other-ws`. The variable `OTHER_HOST` holds the host's URL.

```bash
export ANTHROPIC_BASE_URL="$OTHER_HOST"
ant auth status || exit 1
ant --profile other-ws models list
```

**Line 1: the variable has no effect on line 3.** `ANTHROPIC_BASE_URL` is one of two ways to point `ant` at another host, and `--base-url` is the other. The latest version of `ant`, however, ignores the variable on API requests made with `--profile`, unless a key or token is piped to the command. Such a request resolves its destination in this order:

1. The `--base-url` flag, if passed.
2. The profile's `base_url`.
3. `https://api.anthropic.com`, when the profile has no `base_url`.

As written, the request reaches the intended host only if the profile's `base_url` already points there.

**Line 2: remove the gate.** `ant auth status` reports what the CLI selected and doesn't check health, so the `|| exit 1` test depends on an exit status that scripts shouldn't rely on.

**Line 3: know the failure cases.** Under the same conditions (latest version, nothing piped in), the request fails if `other-ws` doesn't exist. It also fails if `other-ws` is signed out and holds no federation settings. An exported `ANTHROPIC_API_KEY` or `ANTHROPIC_AUTH_TOKEN` won't rescue it, because `--profile` requests ignore both variables.

**Suggested version:**

```bash
ant --profile other-ws --base-url "$OTHER_HOST" models list
```